Claude Opus 5.5 has medium as its default effort level. Effort is a Claude API setting that can be tuned per request or per turn, and it is one of the levers for reducing latency. The Claude Cookbook's latency optimization guide, published November 2, 2026, takes Opus 5.5 at medium effort as its baseline configuration, so that combination supplies the wait times its two example products, a phone line and a chat agent, have to beat.